**Q: I'd like to build a little table of our Anthropic service accounts showing who made each one and when. What information does the list endpoint give back per account?**

The example response for List Service Accounts (`GET /v1/organizations/service_accounts`, Claude API beta organization API) shows eleven fields on each service account object inside `data`:

- Descriptive fields: `id`, `name`, `description`, `type` and `organization_role`
- Creation: `created_at` and `created_by_actor_id`
- Updates: `updated_at` and `updated_by_actor_id`
- Archiving: `archived_at` and `archived_by_actor_id`

For your table, `name`, `created_at` and `created_by_actor_id` are the ones to look at. In the example, the timestamps are strings such as `"2024-10-30T23:58:27.427722Z"`. Archived accounts appear only if you set `include_archived=true`.